**We have Claude generate a wiki that our app then reads from, and I'm tuning how it gets built to cut cost. Rerunning the eval a few times covers the noise, right?**

Only part of it. A fixed prompt is the same text every time, but a built wiki or index is itself a stochastic generation: rebuilding it with identical settings can produce a different artifact. That adds build variance, which repeat evals against a single build will not reveal. Before you judge any edit, run a no-change rebuild control. Rebuild the wiki with nothing altered, evaluate that rebuild, and see how far the results shift. With that measurement in hand, you can tell whether an edit's effect exceeds what a plain rebuild produces.